**Q: Our plugin's hook works fine in chats and tasks on Claude Desktop on 3P but never in Code sessions. The plugin sits in `org-plugins/`. What gives?**

That is expected, because a plugin's source decides where its hooks run:

| Plugin source | Tasks and chats | Code sessions |
| - | - | - |
| Your marketplaces | Yes | Yes |
| The `org-plugins/` directory | Yes | No |
| Uploaded by the user | Yes | Yes |

Plugins in `org-plugins/` don't run hooks in Code sessions. To cover Code sessions too, deliver the plugin from one of your marketplaces. Marketplace hooks in Code sessions require Claude Desktop 1.32352.0 or later, and hooks in chats require 1.52386.0 or later.